Bringing data from Claude for Government Web into Claude Desktop depends on an up-to-date app and on Anthropic enabling the import for the organization. Users ask their administrator, and the administrator asks Anthropic. Two symptoms point here. In the first, **Settings** lacks an **Import & export** page or that page reports import is off; install the latest Claude Desktop version before escalating, since an outdated app is the other possible cause. In the second, the web app import isn't enabled, so the import dialog lacks the button **Sign in to Claude for Government Web…**.